A single `#[Constrained]` attribute in the Claude PHP SDK may carry API-enforced and SDK-validated arguments together. Take this property from a structured outputs model, a class that defines the JSON schema for Claude's response:

```php
#[Constrained(description: 'Age in years', minimum: 0, maximum: 150)]
public int $age;
```

The `description` argument is sent in the schema. The `minimum` and `maximum` arguments are removed from the sent schema, appended to that description, and validated by the SDK against the response.